**Q: Quick check: a channel scope's skills get added on top of the ones @Claude already has from the org, right? Same for plugins?**

Right on both counts. For @Claude, skills and plugins are inherited as a union along the agent scope chain, which runs from the channel agent scope through the workspace agent scope to the org-level agent. An agent scope is a configuration overlay bound to a Slack workspace or channel. Per the `config-guide` skill in the claude-tag-troubleshoot plugin, a scope can add skills but cannot remove a parent's, and plugins follow the same rule. If the org-level agent provides one skill and a channel agent scope adds a second, @Claude has both in that channel.